# How to Install and Use the Replay Theater Mod

Replay Theater is a Claude Code mod (a plugin with a hooks module that can draw its own interface) for reviewing the file edits Claude made in the last turn.

**Before starting.** You need Claude Code 2.1.287 or later, where mods load by default, and a terminal. The mod was built and tested on 2.1.280, and `claude plugin validate` passes on 2.1.285. No environment variables or configuration are required. Its review pane is placed inline above the prompt, or docked to the right in the fullscreen layout.

1. Clone the repository and move into the mods folder:

   ```bash
   git clone https://github.com/anthropics/claude-code-playground.git
   cd claude-code-playground/claude-code/mods
   ```

2. Check the plugin:

   ```bash
   claude plugin validate ./replay-theater
   ```

3. Load it for a single session:

   ```bash
   claude --plugin-dir ./replay-theater
   ```

   Alternatively, install it from the local marketplace in that folder:

   ```bash
   claude plugin marketplace add ./
   claude plugin install replay-theater@claude-code-playground-mods --scope user
   ```

4. Ask Claude for a change that edits files, such as "rename the function greet to welcome everywhere".

5. After the turn ends, open the replay. Either type `/replay` and press Enter, or press `ctrl+x` then `Tab` to focus the band above the prompt and press `r`. With the band focused, Enter on the Replay button does the same thing.

6. Move through the edits in the pane. Press `n` for the next step and `p` for the previous one. To close the pane, press `c` or `Escape`. Clicking the buttons with the mouse works as well.